The file `references/troubleshooting.md` is the troubleshooting guide of the scvi-tools skill in Anthropic's bio-research plugin, kept in the GitHub repository `anthropics/knowledge-work-plugins` under `bio-research/skills/scvi-tools/`. It describes itself as a consolidated guide for diagnosing and resolving common issues across all scvi-tools models. It opens with a quick-diagnosis table that pairs each symptom with a likely cause and a quick fix. Longer entries follow, grouped under headings such as Data Format Issues and GPU and Memory Issues, each giving a cause and code for a solution.